Claude Science is Anthropic's application for the digital steps of research. Those steps include literature review, experiment design, data analysis, figure generation and writeups. The application also tracks the provenance of every artifact, meaning a record of where each one came from. Anthropic's Claude Science product guide gives the reason for this tracking: it allows results to be reproduced and defended.